An accounting tool has an agent build a monthly expense spreadsheet. To get it out, the developer asks the agent to paste the whole file into its final reply and then scrapes the text back into rows.

Claude Managed Agents has a set place for deliverables. Artifacts produced in a session, which is one run of the agent, land in the directory `/mnt/session/outputs/`. The application finds them afterwards by listing files scoped to that session, passing the session's ID as `scope_id`:

```
files.list({scope_id: session.id, ...})
```

Here `session` is the object for the run, and the ellipsis stands for any other arguments the call takes. The developer can drop the scraping step: the spreadsheet goes in `/mnt/session/outputs/` as a real file, and `files.list` with `scope_id` set to `session.id` shows what the run produced.